**`issued_at` and `started`: two clock readings**

`issued_at` and `started` are both captured just before the POST in Anthropic's Python refresh sample for Linked billing (Claude Platform OAuth, beta), but from different clocks. `issued_at` is `int(time.time())`, and adding the response's `expires_in` and `refresh_token_expires_in` to it gives Unix-second expiry times for the access token and the refresh token. `started` is `time.monotonic()`, used only to check the deadline for a second request.

```python
issued_at = int(time.time())
started = time.monotonic()
# after a 200 response:
expires_at = issued_at + body["expires_in"]
refresh_expires_at = issued_at + body["refresh_token_expires_in"]
```